**Writing a test: I return a custom tool result for a subagent, then assert that the subagent's thread contains an event with the same `id` I saw on the session stream. Why does it fail?**

The assertion uses the wrong key. In Claude Managed Agents (beta), your response can appear both on the primary thread (the session-level stream) and on the subagent's own thread, and the two copies can carry different `id` values. Compare `type` together with the call's ID instead. For a `user.custom_tool_result`, that means `type` plus `custom_tool_use_id`. For a `user.tool_confirmation`, it means `type` plus `tool_use_id`. Two events that agree on those fields are copies of one response, whatever their `id` values say.